**Any concrete numbers comparing regeneration noise with scoring noise in a real prompt-tuning loop?**

One hill-climb, an iterative loop of editing a Claude app and re-running a fixed eval, supplies them. The eval scored an artifact generated by the prompt being tuned. Rescoring a fixed build gave noise near ±1.4 on the train mean, the average over the cases used while iterating. Three builds from the very same prompt, however, spanned ~7 points. Every edit had been compared against a single baseline build, so the loop could not tell any of them apart from the default. Rebuilding the baseline a few times with the prompt unchanged before round 1 exposes a gap of this kind.